Competitors can be sorted as incumbents, disruptors and new entrants (by origin), as direct, adjacent and emerging (by posture), as enterprise, SMB and consumer (by segment), or as platform, vertical and horizontal (by business model). When a user has stated no preference, Claude is encouraged to raise the choice with them through the `ask_user_question` tool. These four grouping options are the content of competitor mapping, Step 4 in the competitive-analysis skill from Anthropic's anthropics/financial-services repository.